**Q: Our model gateway throttles big output requests for `claude-opus-4-6`. Is there a per-model cap I can set in self-hosted Claude Managed Agents? Upgrading from 0.16.0.**

There is. Put `max_tokens: 64000` for that model under `models.settings`.

This step is for deployments upgrading from 0.16.0 or earlier that reach `claude-opus-4-6` or `claude-opus-4-7` through a model gateway or Amazon Bedrock. It's conditional: apply it when requests for 128,000 output tokens are refused or throttled there. If your gateway throttles those requests for `claude-opus-4-6`, the condition is met. If you also route `claude-opus-4-7` the same way and its 128,000-token requests get refused or throttled, give that model the same setting.